**Q: We're about to roll Claude for Word out to our team. Beyond installing it, what should we have in place so people use it safely, especially on things clients will see?**

Two of Anthropic's best practices for Claude for Word, the add-in that puts Claude inside Microsoft Word, apply to a rollout. Use appropriate permissions and access controls, and maintain human oversight for client-facing work.

The second point matches the add-in's stated limitations: it is not recommended for final client deliverables or counterparty sends without human review. The first fits another limitation, since the add-in is not recommended for documents with highly sensitive or privileged data without proper controls. Team members should also review tracked changes before accepting them and check outputs against the firm's playbook and standard positions.